A new platform engineer, Tunde, is asked to add automatic checks to his team's Claude Code setup. He has a list of moments in mind: when work begins, when someone types a request, when Claude runs a command and when Claude says it has finished. He wonders whether Claude Code exposes any of them.

It does, through hook events. A hook is deterministic code attached to a fixed point in the agentic loop, and Claude Code fires around 30 hook events over the course of a session. They line up with the moments Tunde listed: a session starts, prompts come in, tools get called and the turn ends.

He doesn't need to learn all of them. A small handful come up again and again, including SessionStart, PreToolUse, PostToolUse and Stop. When he needs a less common one, the hooks reference lists every event.